**How did Satispay decide on Claude Code over other tools? I'd like to know the method, and whether Claude lost anywhere.**

Satispay ran a structured 30-day evaluation in mid-2025, putting Claude Code up against another AI coding tool on real tickets across its Java and Spring services. The rubric had six listed areas: code generation quality, refactoring, adherence to internal patterns, multi-file context understanding, test generation and documentation. Anthropic's case study reports that Claude won on every dimension except one, IDE integration, meaning how the tool fits into the integrated development environment. The case study does not name the competing tool.